`compaction` is a parameter that the Anthropic CLI (`ant`) added as a beta in version 1.33.0, released on 2026-09-15, together with signed compaction blocks. A week later, version 1.35.0 (2026-09-22) added support for inline tool definitions and for MCP (Model Context Protocol) tool-list pinning. The entry announcing those two features was marked beta as well.